Within the Claude for Manufacturing plugin, `morning-plant-pulse` is the only skill that publishes the Operations dashboard. The `daily-production-report` skill, when run alone, keeps offering its page in the conversation, and so does the plugin's Chain 4, another of its multi-skill sequences. The stated reason is that two dashboards showing the same numbers lead a meeting to argue about which one is right.